A special education teacher photocopies a colorful worksheet and finds that the direction to use the blue box no longer makes sense on the copies. She needs pages whose directions survive copying.

The `k12-lesson-plan-creation` skill, included with Claude for Teachers and hosted in anthropics/k12-teacher-skills, has accessibility rules written on the premise that the pages get photocopied. Meaning lives in the words, never in color, position or decoration alone. Students are pointed to "the Evidence column," never "the box on the right." Color is welcome, but it is never the only carrier of meaning. Every write-in space is labeled with what goes in it, and anything drawn rather than written, such as a number line, states its task in words. A page following these rules would name the box by its label.